**`pg_terminate_backend` for a blocked migration**

`pg_terminate_backend` ends a transaction that is blocking the database migration of self-hosted Claude Managed Agents, and that transaction's uncommitted work is discarded:

```sql
SELECT pg_terminate_backend(<pid>);
```

Take the `pid` from the migration log line that reports the wait. If the line has none, get it from `pg_blocking_pids(pid)` on the waiting migration's row in `pg_stat_activity`. On Kubernetes, run `helm upgrade` again after the migration Job finishes or fails.